**Q: A teammate told me Zoom's two scheduler read scopes cover exactly the same endpoints. Is she right?**

She is. The classic OAuth scopes reference in the Zoom plugin for Claude (anthropics/knowledge-work-plugins) describes both `scheduler:read` and `scheduler:read:admin` as "View scheduler" and gives them the same eleven associated APIs in a different order. Those are List schedules and Get schedules, List scheduled events and Get scheduled events, List availability and Get availability, plus Get scheduled event attendee, Get user, List team, get routing response and Report analytics.